**Q: I've built LLM features before, and calling a frontier model across a whole site sounds slow and expensive. What speed and cost does Netomi claim for its adaptive websites, and what is the baseline?**

Netomi Founder and CEO Puneet Mehta claimed sub-second adaptations of the digital experience at less than 10% of the cost of running the full website through a frontier model live. That live approach is the baseline for the cost figure. He credited the result to three technologies working together in Netomi's Agentic Digital Experience (ADX): the stream-based agentic runtime, which keeps interpreting the visit as it unfolds; the digital world model, a structured graph of the brand; and primed reasoning, which works through much of the brand's complexity in advance.